Launching next month, a beekeeping logbook app has no Claude workspace yet beyond the one its organization came with. The developer wants everything the new product stores to fall under the company's own key from day one, and he is deciding where to build.

With customer-managed encryption keys (CMEK) on Claude Platform on AWS, the key is attached to a workspace, and two kinds of workspace are ruled out. The Default Workspace can't be used. A workspace that already has a key attached can't be used either.

An older workspace with no key is eligible, but whatever data it already holds stays under Anthropic's key. That makes a brand-new workspace the ideal target, since no earlier data is left behind. He creates a fresh workspace for the logbook and uses it for the key setup.